Among the plugins that Anthropic's Claude plugin marketplace marks as "Anthropic verified" is one reached at the address claude.com/marketplace/plugins/chdb. Someone browsing the marketplace for verified plugins would find, at that path, the plugin named chDB, whose entry includes a "Plugin source" item with a "View source" link.